**A "trust this site" button that saves the address bar**

A browser extension for freelance translators has a button that adds the current tab to the glossaries their agent may consult. It stores the address as shown, and the agent update fails with a 400 `invalid_request_error`.

Entries in `allowed_domains` and `blocked_domains` on the Claude Managed Agents `web_search` and `web_fetch` tools are plain hostnames: a registrable domain or one of its subdomains, made of ASCII letters, digits, hyphens, underscores and dots. The extension's backend should keep the host and drop the rest:

- Remove the scheme: `https://example.com` becomes `example.com`.
- Remove the port: `example.com:443` becomes `example.com`.
- Remove credentials, such as a `user:password@` prefix.
- Trim whitespace.

A label, meaning one dot-separated part of the name, cannot start or end with a hyphen, so `-terms.example.com` is refused as well.